A placeholder is all that a sandbox holds when an agent uses an environment variable credential in self-hosted Claude Managed Agents. The agent's commands still manage to call the service, because a proxy fills in the true secret on requests bound for hosts named by the credential. Nothing of this works on a default setup: the proxy starts out disabled, and the server accepts this kind of credential only while the proxy is on. The component to enable is the egress gateway, `cma-egress`.